**Hosts that `allowed_domains` and `blocked_domains` reject**

`allowed_domains` and `blocked_domains`, the web tool lists in Claude Managed Agents (beta header `managed-agents-2026-04-01`), reject IP addresses in every form: IPv4, IPv6, bracketed, and numeric shorthand like `127.1`. Bare top-level domains and registry suffixes (`com`, `co.uk`, `gov.uk`) fail, as do single-label names such as `intranet`. The API also refuses credentials, whitespace, and labels that start or end with a hyphen. `localhost` is not accepted, and neither are hosts ending in `.localhost`, `.local`, `.internal`, `.localdomain` or `.invalid`.